**Troubleshooting: Claude Console or claude.ai sign-in fails, or Claude API calls are blocked, on a restricted network**

*Symptom: machines can't connect to the Claude API, Claude Console, or claude.ai at all.*
A network that limits outgoing traffic has to permit connections to Anthropic's inbound IP addresses, the ones your network connects to when it reaches those services (Team and Enterprise plans of claude.ai included). Confirm that the firewall allows `160.79.104.0/23` and `153.61.224.0/22` over IPv4, and `2607:6bc0::/48` over IPv6.

*Symptom: a rule for `160.79.104.0/21` exists, yet connections are still blocked.*
Look at the rule's direction. That `/21` is one of Anthropic's outbound ranges, used when Anthropic connects to your systems, so it may have been added as a rule for incoming traffic. The inbound `160.79.104.0/23` is deliberately contained in it, but a rule for one direction has no effect on the other. Add a separate rule for outgoing connections.

*Symptom: the inbound ranges are allowed, but sign-in fails.*
Claude Console and claude.ai pull resources from other hosts that lie outside the inbound ranges. Sign-in, for example, loads a browser check from hCaptcha, and blocking that check can make sign-in fail. Allow both of these:

```text
hcaptcha.com
*.hcaptcha.com
```

*Symptom: the inbound ranges are allowed, but API requests through Google Cloud are blocked.*
With Claude Models on Google Cloud (Anthropic managed), requests go to Google Cloud's gateway at `claude.googleapis.com`, and the gateway forwards them to Anthropic. Anthropic's inbound ranges don't apply to those API requests, so check whether the network can reach the gateway.